**A pending approval disappears after an interrupt**

An approval prompt in your app can go stale. If you interrupt a Claude Managed Agents (beta) agent that uses async tools, a call that was awaiting your confirmation gets closed along with the script's other open calls. The same can happen when the agent ends the script, the script can't be resumed, the thread's scripts exceed their memory limit, a budget-cap rule applies, an error ends scripts, or a non-budget stop fails a workflow run's thread. In each case the server has ended the script, and closing its calls is part of that.